`overview.css` is the stylesheet for the overview page generated by `launch-your-agent`, a Claude Code skill for building on Claude Managed Agents. It is a sibling file of the HTML, linked and never inlined, and the skill copies it once into the generated `my-agent/` folder. According to CLAUDE.md in the anthropics/launch-your-agent repository, the overview HTML is written a single time. After that it is edited in place, updating any slot whose corresponding field in the build sheet has changed.